**Worked example: handling failures in a migration loop**

This hypothetical case applies the process in Anthropic's July 2026 guide to large code migrations with Claude Code, whose core insight is that you fix the loop that produced the code rather than the code itself.

**Situation.** A team has translated and compiled its codebase using a rulebook, the set of translation rules that agents follow. It now runs the smoke test in step 5 and gets a long list of crashes.

**Sorting the crashes.** The crash list is step 5's mechanical source of truth, playing the role the compiler's error list played in step 4. Following the guide, the crashes are grouped by root cause, and adversarial subagents review the groups.

**Ignoring the one-offs.** In step 6 the test suite reports failures. The engineer does not chase them one at a time. Anthropic's guidance is that individual failures are the loop's job, to be burned down by fixer agents, and that the engineer's attention belongs on patterns.

**Spotting a pattern.** Suppose the same failure appears across many tests. The fix now moves upstream. The engineer amends the rule that produced the bug and regenerates only the files that rule touched.

**Choosing models.** Anthropic advises against using the largest model for everything, because token spend concentrates in the loops. It says smaller models handle the high-volume implementation fan-out well, and that the largest model should be saved for reviewers and for anything that writes rules other agents will follow. An agent rewriting the faulty rule falls in that last category.